**Active work items of the MCP Filesystems Working Group**

The charter of the Model Context Protocol (MCP) Filesystems Working Group, last changed on 2026-10-27, lists two active work items. One is an SEP (an MCP proposal) titled "Filesystem Operations for Resources". The other is taking up SEP-2571, the Resource Submission for Agent Coordination proposal, with its author. Each item has the status "Ideating", an empty target date, and a champion marked TBD.